**Q: I heard there's an LSEG plugin for Claude, but that you need to already have LSEG data access. True? And what would I use it for?**

True: the LSEG plugin is available for users with active LSEG data entitlements. It is a partner-built plugin, introduced in Anthropic's "Cowork and plugins for finance" announcement, that gives financial professionals direct access to LSEG's market data and analytics from within Claude. The announcement lists four uses. Users can build DCF (discounted cash flow) models with live yield curves, draft morning notes with real-time news, rebalance portfolios with current cross-asset pricing, and analyze deals with actual financing economics.